**Setting workspace limits on AWS**

*We use Claude Platform on AWS. Can our provisioning automation set per-workspace rate limits with the Rate Limits API like any other organization?*

No. Setting workspace rate limits through the Rate Limits API is not available on Claude Platform on AWS. The operation in question is the Admin API request that changes a workspace's overrides for one rate limit group, `POST /v1/organizations/workspaces/{workspace_id}/rate_limits/{rate_limit_id}`. In the Python SDK, the same operation is `client.organization.workspaces.rate_limits.update`.

An override is a limit value stored on a workspace in place of the one inherited from the organization. If your provisioning script has a step that writes such overrides through this endpoint, leave that step out of the version you run for Claude Platform on AWS.